The clinical trial protocol template in the clinical-trial-protocol skill of Anthropic's anthropics/healthcare repository cautions that it is just one piece of the information required for an Investigational New Drug (IND) or Investigational Device Exemption (IDE) submission. For complete details it refers readers to the Code of Federal Regulations (CFR): 21 CFR Part 312: Investigational New Drug Application for INDs, and 21 CFR Part 812: Investigational Device Exemptions for IDEs.